**Q: A colleague says there's an MCP proposal to deprecate sampling. That can't be right, since I remember a proposal for sampling with tools. Which is it?**

Both exist. The one you remember is SEP-1577, "Sampling With Tools", a Standards Track Specification Enhancement Proposal (SEP) for the Model Context Protocol (MCP) created on 2025-09-30. Your colleague means the later SEP-2577, "Deprecate Roots, Sampling, and Logging", also Standards Track, created on 2026-04-14. The numbers differ by only their first digit, so they are easy to mix up.

A related proposal followed three days later: SEP-2596, "Specification Feature Lifecycle and Deprecation Policy", a Process SEP created on 2026-04-17. All three have status Final, meaning finalized with the reference implementation complete.